A federation issuer in the Claude API is a record of an external identity provider (IdP) that the organization trusts for the RFC 7523 jwt-bearer grant. The IdP is an OIDC provider, such as GitHub Actions. Federation issuers are part of the Claude API's beta organization endpoints, where each one appears as a `BetaFederationIssuer` object with an ID beginning `fdis_`. The issuer's `issuer_url` has to match the JWT `iss` claim exactly.